**A 1M token context for latency-sensitive traffic**

Heavy request volume, tight latency needs and long inputs can meet in one workload. On October 7, 2026, Anthropic released a model tuned for high-volume and latency-sensitive work that also offers a 1M token context window, 128k max output tokens, and adaptive thinking with the effort parameter. At launch it could be reached on the Claude API, Claude in Microsoft Foundry, Claude Platform on AWS, Claude in Amazon Bedrock, and Claude Models on Google Cloud (Google managed). The model is Claude Haiku 5.5, ID `claude-haiku-5-5`.